**Recovering work that was claimed but not acknowledged**

A work item in a Claude Managed Agents (beta) self-hosted environment can be claimed from the queue and then never acknowledged. The SDK work poller (`work.poller()` in Python, `new WorkPoller()` in TypeScript, `environments.NewWorkPoller()` in Go) can reclaim such items. You choose the threshold in milliseconds, and an item that goes unacknowledged for that long after its claim is reclaimed. Python calls this setting `reclaim_older_than_ms`, TypeScript calls it `reclaimOlderThanMs`, and Go calls it `ReclaimOlderThanMs`.